A greeting-card company's developer opens a prompt saved in the Claude Console in January 2025 and sees temperature 0. A freshly created prompt shows temperature 1. He wonders which value matches API requests that leave this sampling setting out.

The new prompt does. On February 24, 2025, Anthropic changed the Console's default temperature for new prompts from 0 to 1, for consistency with the Claude API's default temperature. Existing saved prompts were left unchanged, so the January prompt kept its 0.

To compare the two verse-writing prompts fairly, or to match the API default, he sets the older prompt's temperature to 1 himself.